**Building a token query over Claude OpenTelemetry spans, one rule at a time**

A request to the Claude API can report its tokens on several spans, so summing a whole export inflates the total. The SQL below assumes a table of your own design, `spans`, whose `input_tokens` and `output_tokens` columns hold `gen_ai.usage.input_tokens` and `gen_ai.usage.output_tokens`.

```sql
WITH unique_spans AS (
  SELECT DISTINCT trace_id, span_id, name, input_tokens, output_tokens
  FROM spans
)
SELECT SUM(input_tokens), SUM(output_tokens)
FROM unique_spans
WHERE name IN ('anthropic.model_request',
               'anthropic.compaction',
               'anthropic.session.outcome_evaluation');
```

**Rule 1: one row per span.** A span can be delivered again, for example on a retry. The pair of trace ID and span ID identifies it, and the `DISTINCT` step is needed whenever the observability platform keeps duplicates.

**Rule 2: three API span types.** The `WHERE` clause names the only spans from the API that belong in the sum.

**Rule 3: no cache columns.** Tokens read from and written to the prompt cache are already inside the input figure. A term for the cache attributes would count them a second time.

**Rule 4: SDK spans only as a fallback.** The query covers requests that have API spans. For a request with none, add a second query over the Anthropic SDK's `anthropic.messages.create` spans of kind `CLIENT`. It sums the same two attributes and, if the API compacted the request's context, also `anthropic.usage.compaction.input_tokens` and `anthropic.usage.compaction.output_tokens`. A client span whose request does have API spans stays out of that second query.